**Why Realism Matters in AI Roleplay Practice: The Yoodli Case**

Yoodli is a secure, experiential learning platform from a North American software startup, built on the Claude Platform. It uses AI sales roleplays so that enterprise teams can practice high-stakes conversations before they happen. Sales reps rehearse discovery calls, customer success teams get ready for escalations, and leaders practice delivering difficult feedback. Their counterpart in each exercise is an AI persona, a simulated character that listens, pushes back and stays in character.

Anthropic's case study on Yoodli describes the training gap that the product addresses. Before AI practice simulations existed, enterprise training teams depended on classroom sessions, recorded examples and occasional practice led by a manager. Roleplays consumed significant manager time, and the quality of feedback changed with the coach. Call analytics could review a conversation after it ended but gave reps no scalable way to practice beforehand. Enablement leaders could see little of who had practiced, how well they had performed, or whether teams were adopting new messaging. Derek Sessions, Yoodli's CTO, said that reps too often learned to handle critical conversations on live customer calls instead of through structured, repeatable practice.

An AI alternative faced a high bar. "These tools often get one real chance to make a first impression with a team," Sessions said. He added that users quickly lose trust in an experience that feels artificial or unhelpful, and are unlikely to come back.

Yoodli's team reached a related conclusion about technical priorities. Latency, the delay before a response arrives, matters in a real-time conversation product, but the team found that conversational intelligence mattered even more. Experienced professionals stop taking the exercise seriously when a persona drifts out of character, raises unrealistic objections or gives generic answers.